A slide for a pharmacy-supplies distributor's steering meeting says "same quality, much cheaper." The developer behind it has a confirmation run that landed right at the edge of tolerance and is deciding how to describe it.

Anthropic's first `hillclimb` search (a Claude API skill command that tests configuration changes) ended similarly on tau2-bench retail on September 6, 2026. The winner, Claude Sonnet 5 at `low` effort plus one prompt edit, cost $0.055 USD per task and confirmed at 74.3% on three fresh runs. The start, Claude Opus 5 at default effort, scored 76.0%. That result sat inside the preset 2-point band by only 0.14 of a task, and below the search's own floor of 43 of 57 held-out tasks.

Consistency slipped too: the winner's five runs spanned 42 to 46 passes, against 43 to 44 for the start. The slide should show the margin and the run-to-run range.